A merchandiser for a sportswear retailer wants a closer look at what visitors put in their baskets, what they bought, and which links took them off the site. Her company uses Eulerian Technologies.

With the Eulerian Marketing Platform MCP, listed on the Claude marketplace, she can have Claude explore Eulerian's data-mining exports. The listing names four kinds: sales, shopping carts, outbound clicks and search engine data. The tool list includes these matching entries:

```
mcp_analytics_datamining_sales
mcp_analytics_datamining_shopping_carts
mcp_analytics_datamining_outbound_clicks
mcp_analytics_datamining_internal_searchengine_request
```

The integration connects Claude directly to her Eulerian account, so she can put her questions about carts, sales and outbound clicks in plain English. Data-mining exports belong to the Analytics & Reporting part of the integration.